Claude Code is the tool Mid-Ohio Food Collective uses to refactor the legacy codebase of FreshTrak, its software platform for pantries and food banks. The code goes back more than 15 years. In Anthropic's case study, Director of Software Engineering Mark Mollenkopf said, "we're now modernizing it with new levels of access, security, and an enhanced user interface." Modernization makes up much of the deeper work that the team's engineers do in Claude Code.